# Briefing for a product owner: what refusal fallbacks buy on Claude Fable 5.2

**The situation.** Our assistant calls `claude-fable-5-2` through the Claude Messages API. Safety classifiers on this model can decline a request. The call still reports HTTP 200, and the decline shows up as `stop_reason: "refusal"`. With today's code, the request stops at that point.

**The proposal.** Turn on refusal fallbacks, an opt-in beta feature that is recommended as the default for Claude Fable 5.2. After a policy decline, the API repeats the same request on a model we name, inside the original call. The engineering change is one header and one body field:

```
anthropic-beta: server-side-fallback-2026-07-01
```

```json
"fallbacks": [{"model": "claude-opus-4-8"}]
```

**What it does not promise.** The fallback model is able to refuse too. When the final response still says `stop_reason: "refusal"`, every model in the chain declined. The product therefore keeps its screen for unanswered requests.

**What it costs.** A rescued turn can have two billed parts. If Fable 5.2 declines mid-stream, that portion is charged at normal rates. The rescue is then charged at the rates of the fallback model, Claude Opus 4.8 in our case. For a decline that happens before any output, Anthropic's page "How refusals are billed" gives the rules.

**Where it cannot go.** Our overnight jobs use the Batches API, which rejects the `fallbacks` parameter, so they stay as they are. A future move to Amazon Bedrock, Vertex AI or Microsoft Foundry would lose the feature, because it is unavailable there. Anthropic's docs do not list it for Claude Platform on AWS either.

**Decision requested.** Approve the change for interactive traffic on the Claude API.